**Q: For simultaneous screen shares in the Zoom Video SDK for Windows, I plan to key my subscription table by the share action pointer rather than by participant. Is that the right key?**

Yes. The screen share guide in the Zoom plugin's video-sdk skill (anthropics/knowledge-work-plugins) recommends a map keyed by `IZoomVideoSDKShareAction*`, the object that `onUserShareStatusChanged` passes in to represent one share stream. It names not tracking by ShareAction as the cause when multiple shares are not handled. One user can have multiple active share actions at the same time, for example a screen and a whiteboard, so the action is what identifies each stream.

```cpp
std::map<IZoomVideoSDKShareAction*, bool> subscribedShares_;

// Subscribe
subscribedShares_[pShareAction] = true;
```

The same map gives you the list of shares to unsubscribe when the session is left.